A controller is asked to approve a system that can buy advertising on its own initiative, and he pictures it spending more to win a customer than the customer will ever pay. Cox Communications and Accenture addressed that risk in their pilot go-to-market agent by adding guardrails around brand, action, profitability, and spend. Katherine Mohrig, who leads the Cox engagement at Accenture, gave the example in Anthropic's June 29, 2026 case study: "You can't spend $10,000 on Amazon ads to acquire this customer who will spend $1,000 total." Within such limits the agent keeps its discretion. "But the agent can choose to place an ad if it believes that will further its goals, and it will generate content for that ad," she said.